**Handover memo: the script that stands up our Production workspace**

You are inheriting a short Python script built on the Admin API, the part of Claude Platform that manages the organization itself. Its calls live under `client.beta.organization`.

```python
org = client.beta.organization.retrieve()
ws = client.beta.organization.workspaces.create(name="Production")

key = client.beta.organization.external_keys.create(
    display_name="prod-key", geo="us",
    provider_config={"type": "aws", "kms_arn": "arn:aws:kms:..."},
)
client.beta.organization.external_keys.validate(key.id)
client.beta.organization.workspaces.update(ws.id, external_key_id=key.id)

client.beta.organization.workspaces.rate_limits.list(ws.id)
```

The opening line fetches organization info. The second creates the workspace, and its `id` feeds two later calls.

Next comes our customer-managed encryption key (CMEK). The SDK exposes these keys through `external_keys`. Ours is an AWS key, so `provider_config` has `"type": "aws"` and the KMS ARN. Please keep the three CMEK lines in their current order: register the key, validate it, then attach it. Attaching has no dedicated method; it is a workspace update that sets `external_key_id`.

One limit on reuse: if you ever move this to Claude Platform on AWS, the CMEK lines won't carry over. The client differs there, and no validate step exists.

The last line pulls the rate limit report for the new workspace. For the whole organization, call `client.beta.organization.rate_limits.list()` instead. Rate limit reports take two optional filters, `model` and `group_type`, for example `rate_limits.list(model="claude-opus-5-6")`. Both lists are paginated, so page through them like other list endpoints.

Should you rewrite the script in another SDK language, the operations keep the same shape and only the spelling changes.